**Fixing `was not checked out` in Claude Code**

The message `was not checked out` can appear when you pull a Claude Code cloud session into your terminal, along with a set of git commands. Execute those commands yourself in your own terminal, but only after halting anything Claude still has running in that checkout. The cloud session's branch also has to exist on the remote, which means it must have been pushed. The message comes from `claude --teleport`.